Yesterday a catering company's order-coordination agent started fine. Today the developer added a Slack connection, and every attempt to start a run is rejected with a 400 error listing hosts that are blocked.

One cause of this in Claude Managed Agents is a mismatch between the agent and its environment, the sandbox config. The agent now declares an MCP server, while the environment uses `limited` networking that does not permit access to it. Session creation fails, and the 400 names the blocked hosts.

Either of two environment changes resolves it. The first is this networking setting:

```
allow_mcp_servers: true
```

The second is to add the MCP server's domain to `allowed_hosts`. With that route, every declared MCP server's domain has to be listed, so connecting Linear next month means adding its domain as well.